**What does Anthropic actually do with the CA certificate I upload for an MCP tunnel, and how can I tell that the upload took?**

Anthropic verifies the inner TLS connection to your proxy against the CA certificates registered on the tunnel. Without an active one, the tunnel can't accept connections. You manage them in the **Certificates** section of the tunnel's detail page in the Claude Console, which takes the admin role. After you click **Add certificate**, look for two signs: the certificate list shows the new entry's fingerprint and expiry, and the slot count on the section header goes up. A tunnel holds up to two active certificates. MCP tunnels on Claude Platform are in research preview.